**Can Claude Opus 5.6 help with 3D or animated material?**

*I'm new to the Claude API and want to make teaching material that shows how a gearbox works, ideally something that moves. Is Claude Opus 5.6 any use for that, or is it only for ordinary programming?*

It suits that kind of project. Claude Opus 5.6 can build 3D scenes, simulations, and animated explainers, and the way it builds them is by writing code. So you would ask for an animated explainer of the gearbox and receive code that produces it.

A second new capability is relevant too: Claude Opus 5.6 can reason about how physical parts fit together and how they work together. For a gearbox, that means you can ask about the relationship between the parts as well as asking for the animation.